**Does filtering out empty assistant turns matter?**

*Our history layer never stores a Claude response that came back empty. Seemed harmless for years. Since we adopted async tools, we sometimes see `each tool_use must have a single result`. Related?*

Quite possibly. With async tools in the Claude Messages API, one call can have several results, but a response from Claude has to sit between any two of them in `messages`. If the response you left out was the one separating two results of the same call, they now have no response between them, and the request returns this 400 error. Omitting a response that `max_tokens` cut off has the same effect. Look for that pair of results; the repair depends on whether the older one is the first running result, a progress update or a final result.